**Picking a model for on-request summaries on Claude Platform on AWS**

Fourteen models from four families can summarize a conversation on request through the Messages API on Claude Platform on AWS, and the Mythos family is not among them. Choose from Claude Fable 5.2, 5.1 or 5; Claude Opus 5.6, 5.5, 5, 4.8, 4.7 or 4.6; Claude Sonnet 5.6, 5.5, 5 or 4.6; or Claude Haiku 5.5. Requests need the `compact-2026-09-04` beta header, since the feature involved, on-demand compaction, has beta status on this platform.